At a podcast-hosting service, a producer sits at the screen while a Claude agent reorganises episode files, and the developer wants the agent's tool calls to be able to stop for her decision. Claude Managed Agents offers the `auto` permission policy, under which a tool call can pause for approval. In the PHP SDK (1.0.0+) it is set as the toolset-wide default:

```php
use Anthropic\Beta\Agents\BetaManagedAgentsAgentToolset20260401Params;
use Anthropic\Beta\Agents\BetaManagedAgentsAgentToolsetDefaultConfigParams;
use Anthropic\Beta\Agents\BetaManagedAgentsAutoPolicy;

$toolset = BetaManagedAgentsAgentToolset20260401Params::with(
    defaultConfig: BetaManagedAgentsAgentToolsetDefaultConfigParams::with(
        permissionPolicy: BetaManagedAgentsAutoPolicy::with(),
    ),
);
```

`$toolset` goes in the `tools` array of `$client->beta->agents->create()`. Setting the policy is half of the work, since the application's loop over the session's event stream has to answer each paused call. An `agent.tool_use` or `agent.mcp_tool_use` event whose `evaluatedPermission` is `'ask'` marks such a pause. If nobody is watching the run, the answer is `deny`, and the loop should never answer `allow` to every paused call.